**Q: How much work did Anthropic's internal security tool actually take off its analysts in a month?**

According to Anthropic's article "How Anthropic's cybersecurity team built a threat detection platform with Claude Code", the tool automated roughly 12,000 queries and 27,000 tool calls, based on 30 days of usage. The tool is CLUE (Claude Looks Up Evidence), the detection and response platform built by Anthropic's Detection Platform Engineering team. It connects Claude to Anthropic's internal systems through tool use. Anthropic estimated that completing the same work manually would have taken 1,870 hours, which it also expressed as 234 person-days. The hours figure is an estimate of manual effort, and the article noted that the results were generated using Claude Sonnet and Opus models.